**Can't switch on screen control in Claude Desktop**

An Enterprise user with a custom role who can't switch on screen control in Claude Desktop needs an Owner to grant that role access to computer use. The general checks are the plan and the platform, followed by an app update and restart. Eligible setups are Windows or macOS 14 or later on Pro, Max, or Ultra, plus the Team and Enterprise public beta, which needs v18.33141.0 or later and an Owner's activation; certain organizations can't activate it. These steps address an **Enable computer use** toggle that is absent or grayed out.